Delete Session Resource, the Claude API's beta endpoint for removing a resource from a Managed Agents session, receives the workspace ID differently in its two cloud examples. The Claude Platform on AWS example uses a header:

```bash
-H "anthropic-workspace-id: $ANTHROPIC_AWS_WORKSPACE_ID"
```

The Google Cloud (Anthropic managed) example has no such header and instead places the ID in the URL path, as `workspaces/$ANTHROPIC_GOOGLE_CLOUD_WORKSPACE_ID`.